Agents in Claude Managed Agents (beta) are reusable and versioned, and a session always needs one that already exists. When Python code wants to state the version as it starts a session, it passes a dict containing the agent's type, ID and version. When the ID alone is enough, `agent.id` can be passed directly. Both go in the `agent` parameter of `client.beta.sessions.create`, next to the environment ID and the `async_tools` setting.

```python
session = client.beta.sessions.create(
    agent={"type": "agent", "id": agent.id, "version": agent.version},  # or agent=agent.id
    environment_id=environment.id,
    async_tools={"type": "enabled"},
)
```